**In the model comparison, some Claude models say "Adaptive" and others say "Adaptive (always on)". Which is which, and what is adaptive anyway?**

Adaptive thinking means the model itself decides how much to think, and you steer it with the effort parameter. It differs from extended thinking, the mode on earlier models where you set a manual `budget_tokens` value. Claude Opus 4.8 and Claude Haiku 5.5 carry the plain "Adaptive" label. Claude Fable 5.2, Claude Opus 5.6 and Claude Sonnet 5.6 are marked "Adaptive (always on)". The distinction matters if you migrate from the legacy Claude Opus 4.8 to Claude Opus 5.6, since you would be going from a model labeled "Adaptive" to one whose adaptive thinking is always on.